A member of a Claude Enterprise organization can have no daily limit and still be capped monthly, since each period resolves on its own. Concluding that someone is uncapped therefore requires checking the other periods too. In the Claude API's List Effective Spend Limits response, which Claude Console organizations cannot request, the uncapped period appears as a row whose `amount` is `null`:

```json
{"amount": null, "period": "daily"}
```